The proposal-builder skill in Anthropic's Small Business plugin directs Claude to take quantities from a drawing's schedules and legends, not by measuring the drawing. Where a schedule is absent and quantities must be counted, Claude is to say so and state the count as an assumption. The skill also treats anything marked "by others" or "NIC" as a scope boundary, which belongs word for word in the not-included section of the proposal.